# Four kinds of second attempt in `/math-proof:siege`, compared

The math-proof plugin's `/math-proof:siege` skill coordinates a judge sub-agent, which plans and writes, and worker sub-agents, which each answer one query. Several things can be run a second time, and each follows its own rule.

**A failed bookkeeping command.** After a wave of workers returns, the session runs the script's `answers` command to learn which queries are finished. If the output is an ERROR line and not a report, the skill says it is safe to fix the command and repeat it. The right order is the run directory first, then query stems such as `round2_q1`.

**An unanswered query.** Each query the script does not mark answered gets one relaunch with a fresh worker, and all such relaunches go out in one message. Answered queries are left alone. If the first worker left an unfinished file, an added paragraph in the prompt passes it to the newcomer. The session then repeats `answers` on every stem of the wave.

**A failed judge step.** An errored or interrupted judge step is relaunched once, at once. Unlike a lost worker, which the skill treats as normal, a second consecutive failure of the same step (an error, or none of its files written) ends the run with a report of where things stand.

**A judge step that asked extra queries.** This relaunch follows no failure. The extra files run as a wave, and the same step is launched once more with a new opening paragraph telling it to read `DIR/extra_q*.answer.md` in the run directory DIR and finish without writing more. Any second batch it writes is left on disk unanswered.